**Plugin parts that chat skips silently**

If part of a Claude plugin works in Cowork and Claude Code but does nothing in chat, and no error message explains why, check whether that part is an agent or a hook. Chat passes over these two component types quietly, except when the conversation uses the unified Claude experience, where chat and Cowork are combined. To confirm that a plugin's agents load, start a Cowork task and check there.